Staff at a publishing house keep failing to reach their Claude Enterprise seats, and the admin, Yusuf, has confirmed why: Google Workspace creates seats under alias addresses through SCIM provisioning but logs people in under their primary addresses through SAML single sign-on.

The fix is to align both on `primaryEmail`, Google's most reliable source. In the Google Admin console, Yusuf does four things:

1. In Apps → Web and mobile apps → [Claude app] → Auto-provisioning → Attribute mapping, he maps the email attribute to `primaryEmail`.
2. In SAML → Service provider details, he sets Name ID to Basic Information → Primary email.
3. In the SAML Attribute mapping step, he maps the email attribute to Basic Information → Primary email.
4. He saves all changes.

A full re-sync must follow, because an incremental sync won't update existing records. Console organizations using SCIM follow the same steps.